**Troubleshooting: `KeyError` in the Claude Cookbook `route` function**

**Context.** Routing dynamically chooses a specialized LLM path from the characteristics of the input. The December 2024 Claude Cookbook notebook "Basic workflows" demonstrates it on customer support tickets with a sample Python function, `route(input: str, routes: dict[str, str]) -> str`, which is not production code. The `routes` dictionary maps route names to specialized prompts.

**Symptom.** The first LLM call completes, "Selected route" is printed, and then the dictionary lookup fails.

**Relevant lines.**

```python
route_response = llm_call(selector_prompt)
reasoning = extract_xml(route_response, "reasoning")
route_key = extract_xml(route_response, "selection").strip().lower()

selected_prompt = routes[route_key]
return llm_call(f"{selected_prompt}\nInput: {input}")
```

Here `llm_call` makes a model call and `extract_xml` returns the content of the named tag. The function calls the model twice: once to classify the input among `list(routes.keys())`, and once to process it with the chosen prompt.

**Cause.** The selection is stripped of surrounding whitespace and converted to lowercase, then used directly as `routes[route_key]`. A key written as `"Billing"` can never match, because even a selection of "Billing" becomes `billing` before the lookup.

**Fix.** Write all keys of the `routes` dictionary in lowercase.

**If the ticket goes to the wrong team.** Read the text printed under "Routing Analysis:". The selector prompt uses chain-of-thought, meaning that the model is asked to explain itself before answering. It requests an explanation in `<reasoning>` tags that considers key terms, user intent and urgency level, followed by the team name in `<selection>` tags. The printed reasoning shows the explanation given for the choice.